How much should an auction house budget for Claude-written catalogs? Its developer has thousands of short lot descriptions plus one enormous essay volume, none needed immediately. She assumes that any discount covers only the prompts and that the huge volume carries a surcharge.

Both assumptions are wrong for the Message Batches API, which processes Messages requests asynchronously. All usage through it costs 50 percent less than standard API prices, and that covers input tokens, output tokens and any special tokens.

The essay volume can use extended output, a batch-only beta feature that raises `max_tokens` from 128,000 to 300,000 through the `output-300k-2026-03-24` header. It needs a model with a batches ceiling in the output limits table, such as Claude Opus 5.5. Those requests are charged at standard batch pricing, so she applies the same 50 percent discount to both kinds of work.